An account executive writes tasks in shorthand full of first names, acronyms and code names, and he wants to find out which of them Claude cannot interpret.

The `update` skill of Anthropic's productivity plugin has Claude try to decode every entity in each task (people, projects, acronyms, tools, links) against the plugin's workplace memory, and track what is fully decoded versus what has gaps. The skill's example:

```
Task: "Send PSR to Todd re: Phoenix blockers"

Decode:
- PSR → ✓ Pipeline Status Report (in glossary)
- Todd → ✓ Todd Martinez (in people/)
- Phoenix → ? Not in memory
```

Claude then presents the unknown terms grouped as questions, such as "What's Phoenix?", each shown with the task it came from. His answers are added to the appropriate memory files: `people/`, `projects/` or `glossary.md`.